A front-end developer has written a chat client against a research agent running on his own machine. His team plans to move the agent to a cluster, and he wonders whether he will have to rewrite the client. In the hosting example of Anthropic's claude-cookbooks repository (`claude_agent_sdk/hosting/`), the interface he coded against stays put. The example deploys a Claude Agent SDK research agent through three tiers: local Docker, Modal and Kubernetes. The agent, the container image and the HTTP interface are the same across all three, and only the operational machinery around the container changes. All three tiers conform to one interface contract, which defines `GET /health` and `POST /sessions/{session_id}/messages` on port 8000. The Kubernetes gateway routes against that same contract.